# Questions and answers: Claude Code's legal notice and trust information

**Who is named in the copyright notice of the Claude Code documentation?**

Anthropic PBC is named. The notice reads: "© Anthropic PBC. All rights reserved. Use is subject to applicable Anthropic Terms of Service."

**What are the applicable Terms of Service for Claude Code?**

Two sets of terms exist, divided by type of user. The Consumer Terms of Service apply to people on the Free, Pro, Max, and Ultra plans. The Commercial Terms of Service apply to Team, Enterprise, and Claude API users.

**Where can a Claude Code user read more about trust and safety?**

Anthropic offers two places, the Anthropic Trust Center and the Transparency Hub.

**What is at https://trust.anthropic.com?**

That address belongs to the Anthropic Trust Center, one of the two sites with further trust and safety information for people who use Claude Code.

**What is at https://www.anthropic.com/transparency?**

Anthropic's Transparency Hub is there. It is the second site for trust and safety information, offered alongside the Trust Center.

**Are the Trust Center and the Transparency Hub on the same address?**

They are not. The Trust Center has its own subdomain, `trust.anthropic.com`, while the Transparency Hub is the `/transparency` path on `www.anthropic.com`.